Legacy zero data retention (Legacy ZDR) on the Claude API does not block requests to features marked "No" for ZDR, unless Anthropic's feature eligibility table says otherwise. Such features are fundamentally stateful: the Batch API stores jobs, the Files API stores files, and code execution runs in persistent containers. Using one is a choice to step outside the Legacy ZDR arrangement for that specific data, which is retained according to the feature's documented policy.